**Q: Zoom Probe SDK enums and constants: what are the main ones?**

The Probe SDK reference map in the partner-built Zoom plugin for Claude, kept in the GitHub repository anthropics/knowledge-work-plugins, names seven key enums and constants for the Zoom Probe SDK:

- `RENDERER_TYPE`
- `NETWORK_QUALITY_LEVEL`
- `BANDWIDTH_QUALITY_LEVEL`
- `PROTOCOL_TYPE`
- `ERR_CODE`
- `SUPPORTED_FEATURE_INDEX`
- `BASIC_INFO_ATTR_INDEX`

Two of them end in `_QUALITY_LEVEL`, one for network and one for bandwidth, so take care not to confuse them. Two end in `_INDEX`, two end in `_TYPE`, and the remaining one is `ERR_CODE`. The map lists these names only and does not give their member values.